Only a project's creator can convert it to the redesigned format that Anthropic put in beta on Team and Enterprise plans on November 30, 2026, and nobody is required to do so. Conversion is ruled out for shared projects and some others, and it is unavailable at launch to organizations with custom data retention. These rules govern upgrades of classic Claude projects, the name now given to the earlier folder-style projects.